Setting aside the 4-series, which Claude model IDs can have a growing conversation summarized automatically at a token count? The list covers `claude-haiku-5-5`; `claude-sonnet-5`, `claude-sonnet-5-5` and `claude-sonnet-5-6`; `claude-opus-5`, `claude-opus-5-5` and `claude-opus-5-6`; `claude-fable-5`, `claude-fable-5-1` and `claude-fable-5-2`; plus `claude-mythos-5`, `claude-mythos-5-1`, `claude-mythos-5-2` and `claude-mythos-preview`. All fourteen are supported by threshold compaction, in beta on Claude Platform.